An agency builds product-description generators for several retailers on Claude Platform on AWS. It gives each retailer a separate workspace and has written access rules that confine each contractor to one of them. The technical lead is now deciding whether contractors should also sign in to the web dashboard, and assumes that the same rules would confine them there.

That assumption is unsafe. On Claude Platform on AWS, identity and access management (IAM) policies that name a workspace's Amazon Resource Name (ARN) grant or deny access to that workspace. A Claude Console session, however, covers the whole organization, and some Console pages bypass IAM checks.

The lead should treat Console sign-in as organization-wide access and decide on it separately from the per-workspace IAM policies that govern the contractors' API calls.